**When to use cross-session messaging**

Cross-session messaging in Claude Code (v2.1.224+ on macOS and Linux, v2.1.234+ on native Windows) fits moments when one session has something another needs mid-task:

- **Handing over a finding**: Claude summarizes a breaking change or decision for the session working on the affected area.
- **Parallel worktrees**: sessions in separate worktrees of one repository learn what landed.
- **Status from long-running work**: a migration or test run reports back.
- **Other machines**: Claude reaches a session on another machine or in the cloud.

For a session on the same machine only, Claude can also request one notice when it next goes idle or exits.